**Does Claude API prompt caching shrink the request, or just the invoice?**

Just the invoice. On every turn of an agentic task, your request still contains the full conversation: system prompt, tool definitions and all earlier turns. Caching removes none of that. What changes is the price, since everything already cached is billed at the cache-read rate of the model you're calling. That rate is a small fraction of base input and differs by model.

So after enabling caching, expect requests to keep growing turn by turn exactly as before, while the repeated portion costs much less. If you want fewer input tokens, that is a separate lever called input-token hygiene, which removes or defers things like reference material, tool schemas and oversized media.